Priya has just taken over a customer support team. Her list for the first month is mixed: a quick vote on shift times, a short knowledge test on a new refund process, a regular update from each agent, and a session where people can ask her questions. She would rather not find a separate tool for each item.

The Polly plugin for Claude names a capability for each of these in its marketplace listing. It can create polls, surveys, quizzes and team check-ins, which covers the vote and the knowledge test. It can run recurring standups and pulse workflows, and a recurring standup fits the repeating update. It also supports Q&A and interactive team participation, which matches her open question session. The listing is at claude.com/marketplace/plugins/polly.